**Q: My agent picks up a web project each morning and starts by reading the previous session's code changes. Is that enough of a health check?**

Reading code isn't enough. Earlier sessions can leave regressions that code-level review alone misses, and browser-based checks catch them. For a Claude computer use agent whose work spans multiple sessions, schedule end-to-end verification at the start of each session as well as after implementation.

In your case, the morning routine would include exercising the application in a browser before new work begins. Anthropic's engineering article "Effective harnesses for long-running agents" goes into detail: https://www.anthropic.com/engineering/effective-harnesses-for-long-running-agents